While drafting an upgrade runbook for an on-premise Kubernetes cluster, an operator at a subtitle-translation service lists what might stop working afterward. The translation pods authenticate to the Claude API with cluster-signed tokens, and the cluster's keys were pasted into the Claude Console months ago.

That pasted copy deserves a runbook step. With Workload Identity Federation (WIF) and `inline` JWKS keys, the customer is responsible for updating the federation issuer when the cluster rotates its service account signing key. Rotation is rare and typically happens only during cluster upgrades. Once it happens, token exchanges fail with a signature error until the new JWKS is pushed.

The step is to refetch the keys from inside the cluster:

```bash
kubectl get --raw /openid/v1/jwks
```

Then update the issuer with the contents of the returned `keys` array, without the surrounding `{"keys": [...]}` wrapper.